Agent Skills, which are modular packages of knowledge, workflows and tool integrations for agents, suit four kinds of need according to Anthropic's guide "Building effective AI agents." The first is domain-specific expertise such as financial analysis, legal review or scientific research. The second is standardized workflows that an organization has refined. The third is specialized tool integrations with databases, APIs and internal systems, and the fourth is industry-specific best practices and compliance requirements.